**Field types for an invoice schema**

*I remember the Claude invoice extraction example using an integer for quantity and the invoice number. Am I remembering correctly?*

Neither is an integer. The Anthropic Python SDK example for structured outputs, the feature that makes Claude's response follow your schema, uses only `str` and `float` for its scalar fields:

```python
from pydantic import BaseModel


class LineItem(BaseModel):
    description: str
    quantity: float
    unit_price: float


class Invoice(BaseModel):
    invoice_number: str
    date: str
    total_amount: float
    line_items: list[LineItem]
    customer_name: str
```

The strings are `invoice_number`, `date`, `customer_name` and each line item's `description`. The floats are `total_amount`, `quantity` and `unit_price`. The request that uses these classes calls `client.messages.parse()` with `model="claude-opus-5-6"`, `max_tokens=4096` and `output_format=Invoice`.